**Glossary: five Priority Tier terms on the Claude API**

*Service tier.* The class of capacity that serves a request. Anthropic has three: Priority Tier, Standard and Batch. Service tiers are a legacy feature.

*Capacity commitment.* The contract that gives an organization access to Priority Tier, where the API prioritizes its requests over all others. Commitments can no longer be purchased. An organization that already has one can use Priority Tier through its contract end date, and one that needs guaranteed capacity should contact Anthropic sales.

*Committed capacity.* A pair of rates rather than a single total. One figure states how many input tokens per minute the commitment covers, and a second figure states how many output tokens per minute it covers. Both appear in every commitment.

*Duration and model version.* The other two parts of a commitment. The duration is 1, 3, 6 or 12 months, and the commitment names one specific model version. Service tiers are available only on select models, through the Messages API:

| Model | ID |
| --- | --- |
| Claude Fable 5 | `claude-fable-5` |
| Claude Opus 4.8 | `claude-opus-4-8` |
| Claude Opus 4.7 | `claude-opus-4-7` |
| Claude Opus 4.6 | `claude-opus-4-6` |
| Claude Opus 4.5 | `claude-opus-4-5-20251101` |
| Claude Sonnet 4.6 | `claude-sonnet-4-6` |
| Claude Haiku 4.5 | `claude-haiku-4-5-20251001` |

*Uptime target.* The availability that Priority Tier aims for, which is 99.5 percent, supported by prioritized computational resources. The figure is a target, and it describes Priority Tier. Traffic above the committed capacity is handled at standard tier, which offers best-effort availability.